To declare a class that receives raw video frames from a Zoom meeting on Windows, the Zoom plugin's raw video capture guide starts with one Windows header, two Zoom SDK headers and one namespace. The Windows header is `<windows.h>`, the SDK pair is `<rawdata/rawdata_renderer_interface.h>` and `<zoom_sdk_raw_data_def.h>`, and the namespace is `ZOOM_SDK_NAMESPACE`. They sit at the top of the renderer delegate's header file, `ZoomSDKRendererDelegate.h`.

```cpp
#include <windows.h>
#include <rawdata/rawdata_renderer_interface.h>
#include <zoom_sdk_raw_data_def.h>

using namespace ZOOM_SDK_NAMESPACE;
```